**Three unclear situations, none of which runs the tool**

The approval prompt crashes, no one is at the keyboard, or a permission value turns up that the code doesn't know. In a Claude Managed Agents session with async tools, the Python reference client is built so that none of these executes the call. A crash inside the developer's `approve(call)` becomes a denial. The unattended case is left to that function, which should refuse. An unknown `evaluated_permission` on a custom tool call halts the client with a `RuntimeError`.

```python
# is_custom: the event is an agent.custom_tool_use; ask and allow were handled above
elif is_custom and event.evaluated_permission != "deny":
    raise RuntimeError(f"Not running {event.id}: its permission is {event.evaluated_permission}")
```